A market analyst sees "1.2 million sessions" over three weeks and starts dividing by days to estimate how much traffic the product gets. A colleague tells her to check how the sample was drawn first.

The calculation would not hold. In Anthropic's May 2026 study of Claude Cowork, the sample was collected at a capped rate, meaning a fixed maximum number of sessions per hour, rather than as a fixed percentage of traffic. As a result, Anthropic says, every number in the report is a share of sampled sessions and not an absolute volume. She can say that business process and operations made up 33.4% of sampled sessions. She cannot infer total Cowork usage or growth from the session or organization counts. Anthropic adds that busier hours of the day are somewhat underrepresented relative to quieter hours.